**What's the URL for Anthropic's Verification Portal, and does everybody get in the same way?**

The address is https://portal.anthropic.com, and signing in there is the usual route. The portal is where you link an AWS account, Google Cloud project, or Azure subscription to an Anthropic organization.

People who sign in to the Claude Console through AWS or Google Cloud take a different path. They go to the Console's Grants or Programs page at https://platform.claude.com/settings/grants and click **Open Verification Portal** instead. However you arrive, look at the organization name at the bottom of the sidebar before linking, because you can't move a linked account to another organization yourself.